**The `principal` field of an `APIKey` object**

On a Claude API `APIKey` object, `principal` names who the API key acts as. For a User it has `type` set to `"user_actor"` and a `user_id`. For a Service Account it has `type` set to `"service_account_actor"` and a `service_account_id`. The field is `null` when the key is not bound to a principal. A key acting as a User looks like this:

```json
"principal": {
  "type": "user_actor",
  "user_id": "user_01WxYzAbCdEfGhJkMnPqRsTu"
}
```